**Web search is always on in Claude, right? I want an answer based only on my uploaded report.**

Not always; the default depends on your plan. On Free, Pro, Max and Ultra plans, web search is on by default. On Team and Enterprise plans it starts off, and an admin can turn it on. To have Claude answer from your documents alone, switch web search off in the + menu. If your + menu shows no web search toggle, write the restriction into your prompt by telling Claude not to search. For your report, a line such as "Don't search the web; answer only from the attached report" states it plainly.